Suppose a company runs one service in Python and another in Ruby, and wants both on Claude API version `2026-10-21`. The target number is easy to remember because it matches across the two languages. No earlier SDK version in either language is on `2026-10-21`; the first ones are version 2.0.0 of the `anthropic` package for Python and version 2.0.0 of the `anthropic` gem for Ruby.